A team wants to know whether its Claude-powered app writes helpful replies to customer questions. Searching each reply for a keyword costs nothing, so the team is tempted to grade that way. Helpful replies can be phrased in many valid ways, though, and the search would measure wording instead of helpfulness. A judge fits this property better. The mistake being avoided is letting price push the eval toward a programmatic check, a code-based grader, for something that takes judgment to assess.